**Q: Our Binder Gauntlet shortlist survived review. What do I hand to the wet-lab team?**

The guide for Binder Gauntlet, the miniprotein binder design skill in anthropics/life-sciences, lists five things for the team that runs your expression and binding assays: the surviving panel, the report, the validation dossier, the models and the controls.

Two assay controls get specific mention. The dossier names a binding-dead mutant for each lead, and you should include it as the assay's specificity control. The target's natural partner serves as a positive control. The guide says a yes-or-no binding readout is the first result that means anything; the interface scores from the computational screen measure only predictor confidence in a modelled interface.